**Two ways a plugin version can look safer than it is**

Age is the first: a plugin version is normally classified when it is stored, using the rules of that moment, so an older result can understate how far the version extends. A missing classification is the second. Versions stored before components were recorded, or with an unreadable `SKILL.md` or command file, can show `null`, which means unclassified. Today's rules never rate a version with an unreadable file of that kind as `contained`. Both cautions apply to `reach` in the Claude Enterprise Plugins API.